**Removing a list entry with gcloud credentials**

Ingrid manages cloud infrastructure for an agricultural analytics company that reaches Claude through Google Cloud (Anthropic managed). A field-trial workspace has to come off the list of a telemetry destination, the place that spans are sent to, and she wants to authenticate with the gcloud credentials already on her laptop.

On this platform, the Remove a Telemetry Destination Workspace call goes through `claude.googleapis.com`, under her project and the `global` location, with a gcloud access token as the bearer token:

```bash
curl https://claude.googleapis.com/v1/projects/$ANTHROPIC_GOOGLE_CLOUD_PROJECT/locations/global/claudeOrganization/invoke/v1/organizations/telemetry_destinations/$DESTINATION_ID/workspaces/$WORKSPACE_ID \
    -X DELETE \
    -H 'anthropic-version: 2026-10-21' \
    -H "Authorization: Bearer $(gcloud auth application-default print-access-token)"
```

`$DESTINATION_ID` is the `tdst_...` ID and `$WORKSPACE_ID` is the `wrkspc_...` ID to remove. The usual `/v1/organizations/...` path follows `claudeOrganization/invoke`. Removal stops the workspace's spans under an `include` list and starts them under `exclude`.